**Require SSO settings after a Claude identity provider is deleted**

Require SSO, the per-domain setting that makes single sign-on mandatory, stays as it was on a domain whose identity provider is deleted from a Claude parent organization. The exception is when the deleted identity provider was the last one with SSO connected. Users on a domain that requires SSO and has no other identity provider with SSO set up can't sign in until an admin routes that domain to another one. Multiple identity providers is in beta for parent organizations enrolled in centralized management on Enterprise plans and Claude Platform.